**sec-default in Cowork cloud sessions**

`sec-default`, Claude Code's built-in security mod for organizations, has its seat decided at every reload by the organization's own `prependPlugins` list, the managed setting that defines the tier above a person's plugins. There is one exception. A Cowork cloud session that asks its organization for its managed settings seats `sec-default` by default, and in that session a `prependPlugins` list that leaves the mod out does not unseat it.